**I need a `chat()` helper that takes a string, returns a string, and copes with very long Claude conversations. How would you structure it in TypeScript?**

Use compaction, a Claude API beta on Fable / Mythos 5/5.1/5.2, Opus 4.6+ and Sonnet 4.6+ that summarizes earlier context server-side. The helper records the user message, makes the beta call, stores the full `response.content` so that `compaction` blocks survive, and returns only the text.

```typescript
import Anthropic from "@anthropic-ai/sdk";

const client = new Anthropic();
const messages: Anthropic.Beta.BetaMessageParam[] = [];

async function chat(userMessage: string): Promise<string> {
  messages.push({ role: "user", content: userMessage });

  const response = await client.beta.messages.create({
    betas: ["compact-2026-01-12"],
    model: "claude-opus-5-6",
    max_tokens: 16000,
    messages,
    context_management: {
      edits: [{ type: "compact_20260112" }],
    },
  });

  messages.push({ role: "assistant", content: response.content });

  const textBlock = response.content.find(
    (b): b is Anthropic.Beta.BetaTextBlock => b.type === "text",
  );
  return textBlock?.text ?? "";
}
```

The type guard narrows the match to a text block, and `?? ""` yields an empty string when none exists.